Tenable Hexa AI, the agentic AI engine of the Tenable One Exposure Management Platform, is given three uses in its Claude Marketplace listing. The first is coordinating complex workflows at machine speed. The second is eliminating manual drudgery. The third is scaling operations before attackers can exploit security gaps. These are the listing's own statements about the product.